The Claude for Manufacturing onboarding interview is built so that the whole thing can be answered in one sitting. It is divided into groups of questions, and any group may be deferred. When one is deferred, it is entered on the gaps list, the record of what is still missing, together with the names of the skills it affects. Nothing in the interview blocks setup.